**Q: If we start using Workload Identity Federation on the Claude Platform, our existing API keys should keep working while we move things over, yes?**

Yes. API keys work alongside Workload Identity Federation (WIF), the Claude Platform feature that issues short-lived, scoped credentials at request time in place of static keys. Because the two coexist, an organization can migrate one workload at a time. You might move a GitHub Actions job to WIF first while other workloads continue with their API keys. To begin, Anthropic points to two starting places: the setup guides, which are available for each identity provider, and the Claude Console, where you can connect your first workload.